**`/<name>` works but `/<name>:<skill>` has vanished, with no error**

In Claude Code, you may find that `/<name>` runs while the same folder's `/<name>:<skill>` commands, agents, hooks, and MCP servers are gone, and nothing reports a problem. The **Installed** tab in `/plugin` shows an item under **Skills**, yet no plugin appears there or in `claude plugin list`. What still runs is the root `SKILL.md`, loaded as a plain skill, which happens only if skills aren't a locked kind. This pattern matches a skills-directory plugin blocked by managed settings.